`spend limit reached`, in lowercase, is the message Claude Code shows when you connect through a Claude apps gateway and have reached the cap that the gateway operator set. It is a different limit from `You've hit your monthly spend limit`, which means that usage credits on a plan with included usage have reached a spend limit.